A question about resting heart rate, HRV (heart rate variability), blood pressure, respiratory rate, blood oxygen, or heart rate in general is one that Claude for Android can answer from recorded vitals. The same goes for steps, distance, floors climbed, active calories, and exercise duration, and for each workout's type, length, distance, heart rate data, and calorie burn. Once the user grants permission, Claude reads all of this from Health Connect, Android's health data platform. Only US users on Android 14 or later with a Pro, Max, or Ultra plan can use this beta.